**Short Python script that calls Claude once. Does the OpenTelemetry setup go above or below the API call?**

Above it. The Anthropic SDK emits its spans through the tracer provider that your application registers, and that registration has to happen before the first SDK call you want traced. A tracer provider is the OpenTelemetry object that creates spans and passes each one to your exporter, the component that prints or sends them. The call itself needs no changes.

```python
from anthropic import Anthropic
from opentelemetry import trace
from opentelemetry.sdk.trace import TracerProvider
from opentelemetry.sdk.trace.export import ConsoleSpanExporter, SimpleSpanProcessor

provider = TracerProvider()
provider.add_span_processor(SimpleSpanProcessor(ConsoleSpanExporter()))
trace.set_tracer_provider(provider)  # register first

client = Anthropic()
client.messages.create(  # then make the call to trace
    model="claude-opus-5-6",
    max_tokens=1024,
    messages=[{"role": "user", "content": "Hello, Claude"}],
)
```